**We assign tags to claude.ai projects by hand. Could our internal project registry push them in, and could we then see cost per tag?**

Yes to both, for Claude Enterprise organizations, and both arrived in beta on December 10, 2026. Project tags classify an organization's usage and cost. The Admin API for project tags gave your own systems three operations: listing your tag keys, adding values to a tag key's list, and setting tags on claude.ai projects. A sync job from your registry could add any missing values and then apply them to each project.

For reporting, the Usage and Cost Analytics API gained breakdowns of usage and cost by claude.ai project and by project tag on the same date. That breakdown was in beta for Claude Enterprise organizations with access to project tags.